**Listing badge holders by course from Claude Academy**

A list of who earned which Claude Academy badge needs two values from every enrollment that the Admin API returns. The time the member got the badge appears only if they have it, so keep the enrollments whose `badge_issued_at` isn't `null`. The label for each course is its English title, which goes missing if the course isn't offered to your organization. Prepare for that case, because `course_title` then comes back as `null`.